/kb-article, the knowledge base drafting skill in Anthropic's customer-support plugin, asks for links that run both ways between two article types. A troubleshooting article, which diagnoses and resolves a specific problem, should point to setup steps with wording like "For setup instructions, see [How to configure X]". A how-to article, which gives step-by-step instructions for a task, should point to fixes: "If you encounter errors, see [Troubleshooting X]".